Three hostnames are involved in a bakery chain's loyalty program: the public site at `https://www.example.com`, an API server, and an image host on a separate domain. Before opening Claude account login to customers, the developer wants to know how many of them need a DNS record.

For Sign in with Claude (in beta), the answer is one. The OAuth app's domain is taken from its homepage, using the hostname with any leading `www.` dropped. A homepage of `https://www.example.com` therefore yields `example.com`, and publishing requires proof of that domain only.

Set the homepage on the **Appearance** tab or in the **Prove your domain** checklist step in the Claude Console, then add the TXT record it provides. The homepage must be on your own domain, because a hosting service's shared domain doesn't qualify. DNS changes can take up to 48 hours.